A high school chemistry teacher, Mr. Okafor, has Claude draft his lab handouts with a custom skill, a folder whose `SKILL.md` file holds the instructions. He pasted a long equipment guide into that file, although only a few labs need it.

Claude reads all of `SKILL.md` every time the skill loads, so the guide gets read even for handouts that never touch it. Long material that Claude needs only some of the time belongs in a separate file that `SKILL.md` points to. Claude opens such a file only when a step calls for it, which keeps the skill quick to load and leaves more of the conversation for the actual task.

He moves the guide into a `references/` folder beside `SKILL.md` and replaces it with one line:

```markdown
If the lab uses a burette, read `references/equipment-guide.md`.
```